Nothing compiles. A contributor to an open-source chess trainer pasted a working Claude example into the project, yet the imports don't resolve, and `Cargo.toml` shows that `anthropic` was added at a version beginning with 0.0.

That version number explains the errors. The official Anthropic Rust SDK for the Claude API, which is in beta, begins at `anthropic` 0.1.0. Releases numbered 0.0.x belong to a community crate whose interface is different, so code written for the official SDK doesn't fit them.

When `cargo add anthropic` selects a 0.0.x release, either the installed toolchain or the `rust-version` declared by the project is too old. The official SDK requires Rust 1.94.1 or later. The fix is to remove the crate, update whichever of the two is behind, and add it back:

```bash
cargo remove anthropic
# update the toolchain or the project's rust-version
cargo add anthropic
```